Priya runs observability for a logistics company and wants to change one trace setting on an export she set up months ago. She worries that leaving the other fields out of her request will wipe them.

On an update it won't. In the Claude API, a telemetry destination is an OpenTelemetry endpoint registered for an organization, and a create or update request sets the settings for the traces it receives through the `TelemetryDestinationTracesParams` object. What an omitted field means depends on the request. On create (`POST /v1/organizations/telemetry_destinations`), a field left out takes its default. On update (`POST /v1/organizations/telemetry_destinations/{destination_id}`), a field left out keeps its stored value. Priya can send only the trace setting she wants to change, and the others stay as they were saved.